# Incident review: a history "cleanup" that broke a Claude agent

**Setup.** A coding agent on the Claude Messages API used a model with preserved thinking. After each tool round it appended a turn-scoped system message, which is a `role: "system"` message with `clear_at: "next_user_message"`. This is a beta feature behind the `mid-conversation-system-clear-at-2026-08-21` header. Such a message reaches the model until a later user message exists, and from then on it is cleared.

**What changed.** One release made three edits to request building:

1. It deleted cleared reminders in order to save tokens.
2. It regenerated older "context used so far" reminders with the latest token count.
3. It removed an ordinary system message ("skip the slow tests in this reply") once that reply was finished.

Long sessions began to return 400 errors.

**Why.** Cleared messages remain part of the history and have to go back verbatim. Dropping one, altering when it clears, or rebuilding it from live state such as a token count or timestamp causes each later thinking block to fail the prefix check on models with preserved thinking, and the request can be rejected with a 400. The deletion had nothing to gain, since a cleared message contributes zero input tokens to response usage and to token counts.

The third edit was harmful too. Removing or rewriting a system message that was already sent invalidates the prompt cache from that position onward. With preserved thinking it also invalidates all later thinking blocks, with the same risk of a 400.

**Fixes.**

- Reminders are stored as sent and replayed unchanged.
- A changed instruction is delivered by appending a new system message.
- Single-turn guidance is marked turn-scoped when first sent and is never removed:

```json
{
  "role": "system",
  "clear_at": "next_user_message",
  "content": "Skip the slow tests in this reply."
}
```